**`complete` in `history-import-status.json` isn't permanent**

The `complete` state in Claude Desktop's `history-import-status.json` (written by version 4.16336.0 and later) means that every step of the migration from a cloud provider to Claude Enterprise that applies on the computer has run. It can revert to `in_progress` after a Claude Desktop update or when Anthropic turns on a new step. Entries whose `reason` is `no_third_party_profile` or `no_third_party_sessions` aren't final either. They change if the user goes on to create chats or sessions with the cloud provider.